The firmware group where Ingrid works keeps its code on a GitLab server that the company runs itself. She has seen colleagues elsewhere let Claude open merge requests and fix failing checks on gitlab.com, and she wants the same on the internal server.

Claude Code's `/ship` and `/steward` commands can connect to a self-hosted GitLab or Bitbucket server. In her local clone, with Claude Code v2.1.348 or later, Ingrid types either command followed by her repository's web address, and that argument connects the server.

Claude Code reads and writes through the server's web API. It can send that API the token or password that git keeps for the repository's HTTPS address, or her `glab` token. Because the server is self-hosted, Claude Code asks her before sending the sign-in.